A cost spreadsheet that divides every input price by ten to estimate cached reads gets Claude Fable 5 right and overstates eight other models. It doubles the true amount for Claude Sonnet 5.5, Sonnet 5.6, Opus 5.5 and Opus 5.6, which bill 5% of base input. It quadruples the amount for Claude Mythos 5.1, Fable 5.1, Mythos 5.2 and Fable 5.2, which bill 2.5%. The value that needs its own per-model column is the prompt cache read rate, for which 10% is only the usual figure.